A new engineer inherits a ticket-routing service for an IT help desk. In the request code for Claude Opus 4.5 she finds the string `interleaved-thinking-2025-05-14` and wonders whether it is leftover clutter that can be deleted.

The string is a beta header. On Claude Platform, beta headers let a developer reach experimental features and new model capabilities before those become part of the standard API. This one is for interleaved thinking, where Claude reasons about a tool result before making its next call.

In the Messages API, Claude Opus 4.5 and Claude Haiku 4.5 have interleaved thinking in beta, so they need the header together with the deprecated extended thinking. Deleting it would stop Claude Opus 4.5 from reasoning between ticket lookups. If the service moves to a model such as Claude Opus 5.5, which has interleaved thinking on by default, the header is no longer required.